**I saw a claim that Claude made HubSpot 40% more productive across the whole company. Is that accurate?**

The claim is narrower than that. HubSpot reported productivity increases of up to 40% across two kinds of work, web development and content creation workflows, and its marketing team credited the gain only in part to Claude. The number comes from HubSpot's own internal analysis of select customer implementations within specific departments through 2025. The HubSpot case study on Claude labels such metrics illustrative only and warns that results vary by configuration, usage and context, so the figure is not a company-wide measurement.